Every so often, the warehouse assistant that Olumide wrote in Python fails right after a stock search that finds nothing. His Model Context Protocol (MCP) server answers such searches with a blank string, and his client forwards that blank string to Claude as a text block.

The cause is a rule of Anthropic's Messages API: it rejects empty text blocks. The Python "Build an MCP client" tutorial, which uses the MCP Python SDK 2.4.0 or higher, therefore removes them while converting an MCP tool result into content for a `tool_result`. After building the list of converted blocks, Olumide filters it in one line:

```python
content = [block for block in content if block.get("text") != ""]
```

Image blocks have no `text` key, so the filter keeps them and drops only the text blocks whose text is empty.